Before asking an agent to look over her elevator-maintenance scheduling app, a developer zips the project and hunts for somewhere to put it. The code is already on GitHub, and the changes sit on a branch.

Claude Managed Agents (beta header `managed-agents-2026-04-01`) can mount the repository into a session. She adds a `github_repository` entry to the `resources` array in the raw HTTP body of `POST /v1/sessions`:

```json
"resources": [
  {
    "type": "github_repository",
    "url": "https://github.com/owner/repo",
    "mount_path": "/workspace/repo",
    "authorization_token": "ghp_...",
    "checkout": { "type": "branch", "name": "feature-branch" }
  }
]
```

There are five fields to fill in. `type` marks the kind of resource, `url` points at the repository, `mount_path` is where it gets mounted, and `authorization_token` carries her token. `checkout` is an object rather than a bare string: it pairs `"type": "branch"` with the branch's `name`. The agent itself must be created before this session request is sent.